A connector can be authenticated yet switched off for one chat, and an advisor in that position should hear that they can turn it on in that chat, not that the system is unconnected. In `ListConnectors` output this state looks like `connected: true` together with `enabledInChat: false`. Where `connected` is absent or `null`, the status is simply unknown and must not be reported as disconnected. Because of these cases, the `/pre-meeting` skill of Claude for Financial Advisors, an Anthropic plugin, directs Claude to `enabledInChat` rather than `connected`.